The SDK-built `Message` is the place to read content, tool inputs, stop reason and usage after streaming with the Claude API C# SDK. A stream delivers deltas, which are incremental pieces of the response, and the SDK itself assembles the final object. Application code should not rebuild it by concatenating those pieces.

```csharp
Message message = await client.Messages.CreateStreaming(parameters).Aggregate();
```

Code that also handles events gets the same kind of object by collecting them with a `MessageContentAggregator` and calling `aggregator.Message()` after the loop. Only one of the two routes may be used per stream, since each pass sends a new request.